**Beginner question: a tutorial told me to "send the beta header" for compaction. What does a beta header do, and which value do I use?**

A beta header gives your Claude API request access to experimental features and new model capabilities that have not yet become part of the standard API. Keep-tail compaction, which summarizes older turns and sends the recent ones word for word after the summary, is in beta on select models and requires the value `compact-2026-09-04`. The Python SDK takes it through the `betas` argument:

```python
response = client.beta.messages.create(
    model="claude-opus-5-6",
    max_tokens=8192,
    betas=["compact-2026-09-04"],
    messages=history,
)
```

Include it on the compaction request and on the request that continues from the summary. With Amazon Bedrock (bedrock-runtime) and InvokeModel, the beta travels in the request body.